**Replacing a home-made function-calling convention**

Years ago, Farah taught her weather bot to reply with lines like "CALL get_forecast", which her Python code parses in order to run a function. She wants the supported way of letting Claude call her functions.

That feature is tool use. It entered the Anthropic Python SDK as a beta in version 0.23.0 (2024-04-04). Version 0.26.0 (2024-05-16) added the `tool_choice` parameter, image blocks inside `tool_result.content`, and streaming for `tool_use` blocks. In version 0.27.0 (2024-05-30), tool use became generally available, including on third-party platforms.

Farah wants to return radar pictures as the result of a tool, which depends on the image blocks from 0.26.0. She also prefers to avoid betas, so her minimum version is 0.27.0, where tool use was generally available.